A freelance designer has finished a mockup of a booking screen for a client's fitness studio app. No colleague is around to look it over, and he worries about two things: whether people will find the screen confusing, and whether it matches the buttons and styles that the client already uses.

Design critique is one of the uses that the Design plugin for Claude lists in the Claude Marketplace. Critique here means a review of a design for problems. The listing's example prompt addresses both of his worries in one line: "Review this mockup for usability issues and consistency with our design system". Usability covers the question of confusion, and the design system is the client's shared set of components and styles. After adding the plugin to Claude, he can use that prompt for his booking screen.